One connector, two skills and six slash commands make up a Claude marketplace plugin built for tinydot sites. The commands are `/sites`, `/review`, `/import`, `/edit`, `/draft` and `/customize`; the skills are `tinydot-sites` and `tinydot-content`; and the connector reaches `mcp.tinydot.com`. All nine pieces are included in the Tinydot plugin.